**Q: Am I right that Claude can help debug transactions through the Cashfree connector?**

Yes, the Cashfree listing on the Claude marketplace names debugging transactions as one of the tasks Claude can handle through the connector. It appears alongside three others: tracking live payment flows, managing settlements and analyzing business performance. The listing presents these as a range running "from tracking live payment flows and debugging transactions to managing settlements and analyzing business performance," and it describes Claude as becoming "your unified AI-powered Cashfree assistant for every payments-related task." That description is the listing's own claim about the connector.